**Q: Reviewing a teammate's Agent Skill. One helper script has a bare `37` in it and no comments. What standard should I hold bundled scripts to?**

That unexplained number is a "voodoo constant," a value with no justification. Scripts in an effective Skill have none, so ask your teammate to justify why it is 37.

Apply three more checks. The script should solve the problem itself rather than defer it to Claude. It should have clear documentation. Its error handling should be explicit and helpful, as in a validation message like "Field 'signature_date' not found. Available fields: customer_name, order_total, signature_date_signed," which points to the specific problem and helps Claude fix it.